**I have a Claude Console login, so I assumed I could just download self-hosted Claude Managed Agents. Where's the link?**

A login isn't the deciding factor; your organization needs to have access. To request access to self-hosted Claude Managed Agents, contact your Anthropic account team. The same team handles requests for the download of the release archive, the `.tar.gz` file from which you start the Docker Compose stack.

Check first whether a colleague has already arranged this. If you belong to a Claude Console organization that has access, sign in to the Claude Console at https://platform.claude.com and switch to that organization. Then reload the self-hosted quickstart page in the Claude Platform docs.